No join through the Zoom Meeting SDK can happen without a token showing that the application is authenticated to use the SDK. To produce it, the application's server uses the SDK Client ID and Client Secret. The result is a JSON Web Token known as the JWT signature, which the Zoom plugin in Anthropic's knowledge-work-plugins repository describes as needed for each and every join.